**Can I do a find-and-replace of `/cma-onprem/` with `/cma-server/` in our proxy rules? I heard the path was renamed in newer self-hosted Claude Managed Agents releases, and we're coming from 0.15.0.**

Copy the rules; a replace would break things. When you upgrade from 0.16.0 or earlier, the new release calls `/cma-server/` paths, so each proxy or firewall rule you have for `/cma-onprem/` needs a matching `/cma-server/` rule. Without those, requests to the new release can fail.

The original rules still have a job, though. Old sandboxes keep using `/cma-onprem/`, and so does the console on your server. You want both sets in place, and the time to add the new ones is while the old release is still running.